# Tool audit: three custom tools in a warehouse agent

A team running a Claude Messages API agent wants slow tools to answer with `status: "running"` (a running result) and deliver output afterward in late results. This requires the wait tool in `tools`. The audit found one problem in each of three custom tools.

| Tool | Finding | 400 error it would cause |
|---|---|---|
| `wait` | Its name collides with the wait tool | `Tool names must be unique` |
| `recount_stock` | Code that Claude writes calls it | ``a `tool_result` for a call made by a program`` |
| `find_tools` | It returns `tool_reference` blocks | ``a `tool_result` that holds a `tool_reference` block`` |

**`wait`.** No two entries in `tools` may share a name, and the wait tool's name is fixed. The custom tool becomes `hold_shipment`, and its earlier calls in `messages` take the new name too.

**`recount_stock`.** Under programmatic tool calling, a call that comes from Claude's code can't be async. The code waits about 4 minutes, and one final result is due in that window. A quick recount is answered on completion. A longer one gets a final result in time that says the recount continues, and Claude can collect the numbers through a later call, such as one to a status tool. The team instead restricts the tool to direct calls, which can be async:

```json
"allowed_callers": ["direct"]
```

Omitting `allowed_callers` has the same effect.

**`find_tools`.** A call that returns `tool_reference` blocks takes one result and no more. Neither a running result nor a late result may include such a block, even alone. The repair differs for a first result, a progress update, and a late result that ends the call. The team avoids all three cases by answering each call with one final result, after the tool finishes, that has only those blocks.